`--max-idle` defaults to `60s` on `ant beta:worker poll`, the command that runs the `ant` CLI worker for a self-hosted Claude Managed Agents environment. Another default worth knowing is `.` for `--workdir`, the directory that tools operate in and that tool calls are sandboxed to. The command accepts `--unrestricted-paths` and `--log-format` as well. The details of these options are printed by the built-in help:

```sh
ant beta:worker poll --help
```